An orchestra's librarian reports three oddities after a database restore: yesterday's program notes are missing, an uploaded score has no contents, and the weekly rehearsal digest never ran.

Each has an answer on self-hosted Claude Managed Agents.

- **Missing notes:** what clients wrote after the backup is still in the database whose name ends in `_upgraded`. The developer keeps it until that data is no longer needed, then drops it.
- **Empty score:** on servers that use the Files API, this command lists the files whose contents are gone. The documentation in the new release archive shows how to run it.

```
cma-server files audit
```

- **Silent digest:** scheduled deployments that the administrator paused go back to their creators, who unpause the ones that they still want.